Hundreds of tools back a manufacturing planner's assistant on Claude Sonnet 5.5, so its developer wrote a keyword filter that picks a different handful for `tools` on every request. A reviewer's comment says only "look at `defer_loading`", and he doesn't know where that name belongs.

On Claude Platform, `defer_loading` is part of tool search, and Anthropic's tool search tool page covers it together with search itself.

The filter has a cost worth measuring first. Claude Sonnet 5.5 has preserved thinking: a `thinking` block's `signature` records the set of `tools`, and the Claude API requires a match on replay. A list that changes between requests loses the reasoning after the edit (`drop_block`) or fails the request (`error`). Whatever replaces the filter, he confirms the result by comparing the share of conversations that break before and after.